**Surely the older Claude Opus 5 is the cheaper way to try fast mode than Opus 5.5 or 5.6?**

It's the reverse. In fast mode, the premium-priced option that provides up to 2.5x higher output tokens per second, the newer models have the lower rates:

| Model | Fast mode input | Fast mode output |
| --- | --- | --- |
| Claude Opus 5.6 | $8 / MTok | $40 / MTok |
| Claude Opus 5.5 | $8 / MTok | $40 / MTok |
| Claude Opus 5 | $10 / MTok | $50 / MTok |

MTok means one million tokens, and prices are in USD. Note as well that fast mode on Claude Opus 5 is in research preview. On Claude Models on Google Cloud (Google managed), Google Cloud sets its own fast mode prices.